**How to change one region's key or bucket for a user profile on Google Cloud's Agent Platform**

A user profile in the Claude API can have encryption keys and storage buckets for Claude on Google Cloud's Agent Platform. Two beta endpoints in the User Profiles Providers group read and update these Google-managed data controls. The steps below change the setting for a single region while the other regions keep theirs.

**1. Look at the current settings.** Call Get Google-Managed Data Controls, putting the profile's ID in place of `{user_profile_id}`:

```
GET /v1/user_profiles/{user_profile_id}/providers/google/data_controls
```

The call returns the encryption keys and storage buckets that belong to the profile, together with a status for each region.

**2. Choose the change.** Update Google-Managed Data Controls can change the key or the bucket set for a region. It can also turn a control on or turn it off.

**3. Send the update.** Use the same path, this time with `POST`:

```
POST /v1/user_profiles/{user_profile_id}/providers/google/data_controls
```

Include only the region whose key or bucket should change. Every region that you leave out of the request stays as it is, and so does every control that you leave out. Leaving a control out does not switch it off; to turn a control off, the update has to include it.

**4. Read the settings again.** Repeating the `GET` request from step 1 retrieves the profile's keys and buckets once more, along with each region's status.